Couples chat with a wedding-planning assistant for months. To stay tidy, the code rewrites the guest count in old messages, deletes the "book venue" function from the request once a venue is booked, and returns the model's earlier reasoning with each turn.

On Claude Sonnet 5.6, code that sends thinking blocks back keeps earlier turns, the system prompt and the tools unchanged. For projects coming from Claude Sonnet 5.5, edits to earlier turns now return errors by default. The developer stops rewriting old messages and retires the booking tool mid-conversation with a `tool_removal` block.

Two related steps apply to every starting model. When a conversation changes models, as these long chats will during the upgrade, the request carries the full history. An agent that clears tool results, such as old vendor searches, needs testing on Claude Sonnet 5.6.